**`auth_time`, `amr` and `acr`**

These three claims are optional in Claude-issued identity assertions, the signed JWTs that Enterprise Managed Auth (Claude Team and Enterprise plans) presents to a connector's authorization server. `auth_time` records when the identity provider authenticated the user, or otherwise when the user signed in to Claude. `amr` and `acr` come from the identity provider, and Claude forwards them without modification. The absence of `amr` is not evidence that the user skipped multi-factor authentication.